**The "Relay" step of the fraud-detection skill**

In Anthropic's anthropics/healthcare repository, the fraud-detection skill's "Relay" step defines what Claude reports back after an investigation. Claude passes on the ranked referrals from the workflow result, each with its NPI (the provider identifier), schemes, exposure $ and confidence, along with total exposure. Wherever the result cites numbers, Claude repeats it verbatim. If `meta.disclaimer` is set, Claude surfaces it. Claude may not add any dollar figure or rule that the deterministic floor, the skill's model-free detection layer, did not produce.